**Reading `ant beta:sessions:events list` piece by piece**

Every command of `ant`, the command-line tool for the Claude API, follows the pattern `ant <resource>[:<subresource>] <action> [flags]`. In the example below, `beta:sessions:events` is the resource, with colons separating the nested levels. `list` is the action, and `--session-id` is a flag.

```bash
ant beta:sessions:events list --session-id session_01...
```

The resource always precedes the action. `ant --help` prints the complete set of resources, and adding `--help` to a subcommand shows the flags that subcommand accepts.